**One advisor config for several main models**

*Hi all! Our router sends requests to Opus 5.6, Opus 5.5, Opus 5, Sonnet 5.6, Fable 5 or Mythos 5 depending on the task. I'd love a single advisor definition that works everywhere. Possible?*

Yes. In the Claude API advisor tool (beta), the executors `claude-opus-5-6`, `claude-sonnet-5-6`, `claude-opus-5-5`, `claude-opus-5`, `claude-fable-5` and `claude-mythos-5` (the request's `model`) share one list of advisors (the tool's `model`): `claude-mythos-5-2`, `claude-fable-5-2`, `claude-mythos-5-1`, `claude-fable-5-1`, `claude-mythos-5`, `claude-fable-5`, `claude-opus-5-6`, `claude-opus-5-5` or `claude-opus-5`.

Avoid `claude-sonnet-5-6` as the shared advisor. Among these six executors, only `claude-sonnet-5-6` accepts it, so the other five would return `400 invalid_request_error`. Choosing `claude-opus-5-6` also produces a 400 when the organization doesn't meet its data retention requirement; `claude-opus-5-5` is the one to use there.